Marketers who advertise on several channels may want one unified view of reporting and attribution without assembling it from separate dashboards. A plugin in the Claude marketplace is aimed at that job: it answers such questions conversationally and only reads data, never changing it. That plugin is Adspirer Marketing Analytics & Attribution, which its listing calls a read-only marketing analytics agent.